`page.extract_tables(table_settings)` is the pdfplumber call that the pdf skill's REFERENCE.md in Anthropic's anthropics/skills repository uses for tables with complex layouts. The settings dictionary sets both `vertical_strategy` and `horizontal_strategy` to `"lines"`, `snap_tolerance` to 3 and `intersection_tolerance` to 15. For visual debugging of the extraction, the example renders the page with `page.to_image(resolution=150)` and saves it.

```python
import pdfplumber

with pdfplumber.open("complex_table.pdf") as pdf:
    page = pdf.pages[0]
    table_settings = {
        "vertical_strategy": "lines",
        "horizontal_strategy": "lines",
        "snap_tolerance": 3,
        "intersection_tolerance": 15
    }
    tables = page.extract_tables(table_settings)
    img = page.to_image(resolution=150)
    img.save("debug_layout.png")
```